# Decision Guide: Three Choices Panther Made When Adopting Claude

Panther, a cloud security monitoring company, made three decisions when adding AI to its platform. Anthropic's case study records the reasoning behind each.

**Which model family?** Panther evaluated multiple AI models and picked Claude. Founder Jack Naglieri explained: "We selected Claude for its unmatched creativity and reasoning abilities in security rule writing, alert triage, and analysis." He added that the model's contextual understanding and its ability to process complex security scenarios stood out in Panther's evaluation.

**Which model for which task?** Panther matched model size to task difficulty. Naglieri said that smaller models like Haiku handled simpler summarization tasks, which helped optimize costs, while Claude 3.5 Sonnet handled more sophisticated analysis. He described the split as a balance of performance and efficiency.

**Where should the model be accessed?** Security and privacy drove the decision to implement Claude in Amazon Bedrock. "The biggest thing is privacy and the single tenancy nature of Panther," Naglieri said. Single tenancy means that a customer does not share its deployment with other customers. The case study states that each customer's security data stays inside that customer's own AWS environment, never traversing the public internet or being exposed to shared infrastructure.

CEO William Lowe described how this third choice works at deployment time: "Each new Panther instance deploys in its own AWS account, providing true isolation while maintaining consistent security controls." Lowe also said that accessing the service through account-level integration speeds things up.